**Fallback values of the six Claude Tag settings**

Each setting in the Claude Tag API (beta, Claude Enterprise only) has a value that applies when no level sets it, meaning the channel, the workspace and the organization's Slack defaults are all unset:

```json
{
  "enabled": true,
  "instructions": null,
  "model": null,
  "environment_id": null,
  "guest_policy": {"type": "restrict"},
  "reply_mode": null
}
```

A `null` in `model` stands for the product's default model. For `reply_mode`, only the channel's own value counts.